A federation rule needs the `workspace:manage_tunnels` scope before an MCP tunnel deployment on Claude Platform can use Workload Identity Federation to authenticate to the Tunnels API. An OIDC issuer must also be registered, and you must hold permission to manage federation rules. Those three items are the prerequisites for programmatic access, the recommended authentication method in the MCP tunnels research preview.